**Tracking speed and cost apart from quality**

How good an answer is and how long it took or what it cost are different questions about a Claude-powered app. An eval therefore gives time, spend and output token count their own columns rather than blending them into one combined score. The values chosen for tracking are captured for each case, no matter how quality is being judged. These extra per-case measurements are called side-channel metrics.